Wiley Scholar Gateway is a connector listed in the Claude marketplace under the tagline "Enhance responses with scholarly research and citations." According to that listing, it enables Claude to generate responses grounded in peer-reviewed sources. The citations in those responses are described as verifiable, and they come with DOI links, a DOI (digital object identifier) being a persistent identifier for a published work.